Priya joined a hardware distributor's legal team last week and would rather not type a long description of the business into a setup prompt.

Part 1 of the cold-start interview in the ip-legal plugin (Anthropic's claude-for-legal repository) covers practice-area mix, takes 1-2 minutes, and opens by asking what the user's company does. The skill calls this "the single most important context," because a SaaS vendor's playbook, a hardware distributor's playbook and a services firm's playbook are completely different. Priya does not have to write it out. She can paste a link to the company website, its "about" page, its Wikipedia article or its latest 10-K, and the interview extracts what it needs. Alternatively, she can give one sentence: what the company sells, to whom, and how (direct sales, channel, marketplace or subscription). A private-practice firm answers for the clients it does most of its IP work for.